**Design files in our tool live at stable links, but people re-upload new versions under the same link. What's the safe way to give one to Claude Haiku 5.5 in a long thread?**

Send it as a `file_id` or as base64, and do that from the very first request. A stable link doesn't help here, because for a file sent by URL the Claude API compares the fetched bytes. After a re-upload, the earlier message effectively holds different content.

Claude Haiku 5.5 is a model with preserved thinking, and on those models a changed earlier message can invalidate the thinking after it. The request then fails the prefix check and can get a 400 error. URLs remain fine for files whose content stays fixed, even when an expired signed link has to be reissued.